`/law-student:study-plan` is where the `cold-start-interview` skill sends a regular law student, meaning one who is not in bar prep, once setup of Anthropic's law-student plugin is done. It builds a study schedule from the student's classes, exam dates and weak areas, and suggests when to drill, when to outline and when to do practice exams. The setup skill, in the claude-for-legal repository, recommends a plan before a drill on the reasoning that "Plans beat cold-drilling for a semester."